An owner who wants Claude working inside the business's existing tools needs a paid Claude plan, and any paid plan qualifies. Anthropic's recommendation is the Team plan when the business has more than one person. After installing, the user says "set me up" and connects one or two tools. The product set up this way is Claude for Small Business, and its workflows list and step-by-step install guide are on Claude Academy.